One regional endpoint is enough to see an organization's complete set of Safety Cases on Claude Platform on AWS. Each region's base URL answers with the Safety Cases of every region, so looping over regions adds nothing. The caller proves its identity with AWS credentials and can omit the `anthropic-workspace-id` header. This is how requests work in the Safety Cases API, the beta part of the Compliance API for listing, reading, and responding to Safety Cases.